**Audit checklist: Sonnet requests that leave effort unset**

Effort is the Messages API control, `output_config.effort`, for how many tokens Claude spends on a response. A request with no value runs at the model's default. Search your codebase for such calls and check each against its model.

1. **Claude Sonnet 4.6.** The call is running at `high`, which can bring latency you did not expect. Set a level explicitly. The recommendation for most applications, tool-heavy workflows and code generation among them, is `medium`. Keep `high` for complex reasoning, where quality outweighs speed or cost.
2. **Claude Sonnet 5.** The default is `high` on the Claude API and in Claude Code, and it suits complex reasoning, coding and agentic tasks. If cost is a concern, `medium` is the step down, comparable to Claude Sonnet 4.6 at `high`.
3. **Claude Sonnet 5.5.** The Claude API default is `high`, which is the right place to begin unless the workload is agentic or latency-sensitive. Flag any level copied from a Claude Sonnet 5 configuration too. The five levels are calibrated differently and yield different amounts of thinking, so rerun your evals across the levels.
4. **Chat endpoints.** On Claude Sonnet 5.5, begin chat and other latency-sensitive work at `medium` or `low`. On Claude Sonnet 5 and Claude Sonnet 4.6, `low` fits high-volume or latency-sensitive chat and non-coding uses.

A corrected Claude Sonnet 4.6 call in the Python SDK:

```python
client = anthropic.Anthropic()

response = client.messages.create(
    model="claude-sonnet-4-6",
    max_tokens=4096,
    messages=[{"role": "user", "content": "Write a function that merges two sorted lists"}],
    output_config={"effort": "medium"},
)
```